**Q: Can I rely on the Claude Compliance API feed to show every time an OAuth app loses its connection to our organization?**

No, not every revocation is recorded. The feed at `GET /v1/compliance/activities` has the type `platform_oauth_connection_revoked`, which records that an OAuth connection, meaning the consent given to an OAuth app, was revoked. After that, the app can no longer get new tokens through the connection.

The gap concerns revocations made by the app, or by the organization that registered the app. Such a revocation is recorded, if at all, only in that registering organization. For an app that another organization registered, the absence of this activity in your feed does not prove that the connection is still active.